A ski resort's staff check lift-pass records from Claude, reaching a server inside the resort's network. The developer has a mail rule that pages him whenever Anthropic writes to the admin address, and he counts on it to reveal changes to the trusted certificates.

The rule will never fire for that. With MCP tunnels in Claude Enterprise, Anthropic sends no email when a tunnel's certificate authority (CA) changes. The CA certificates are what Anthropic uses to verify the resort's proxy, so spotting a CA that the resort didn't add is the resort's own job.

He should look at the tunnel's page in **Organization settings > Tunnels** and, if the Compliance API is turned on, alert on `tunnel_certificate_added` and `tunnel_certificate_revoked`. Alerts aren't sufficient alone, so he also checks the tunnel's CAs after setup and on a schedule.